**Q: My plan is to build a fresh agent definition for each user conversation in Claude Managed Agents. Does that sound right?**

You don't need a new one per conversation. In Claude Managed Agents (beta), an agent is a reusable resource that holds the model, system prompt, tools, MCP servers and skills. You create it a single time, keep the ID that comes back (it looks like `agent_01HqR2k7vXbZ9mNpL3wYcT8f`), and refer to that ID whenever you start a session. Agents also carry a version number, and one versioned definition is easier to manage across many sessions. So for your app, create the agent up front, store its ID, and have each new conversation start a session that references it.